Marisol writes children's fiction and uses a short Python script to draft story collections through the Claude API. She asked for five animal stories of at least 1000 words each, and the reply stopped partway through the fifth.

The Claude Cookbook notebook "Sampling responses from Claude beyond the max tokens limit", published May 8, 2024, covers this case. It gets a response longer than one request's `max_tokens` limit by prefilling: the cut-off text is sent back as an assistant message, and Claude continues it.

The notebook runs on `claude-haiku-4-5`, a legacy model, because this continuation is only accepted on Claude Haiku 4.5. Claude Opus 5.5, Claude Sonnet 5.5, Claude Fable 5.1 and Claude Haiku 5.5 return a 400 for a request that ends with an assistant message. Marisol should check which model her script calls before she copies the technique.